Graph Maker, Pagespool's plugin in the Claude marketplace, produces three kinds of graph, according to its listing. The first is lines over time, which come with a goal, a normal range and notes. The second is bars that compare amounts. The third is stacked bars, which show what a total is made of.